**Q: Our app runs on both Claude Haiku 4.5 and Claude Sonnet 4.5. They have the same version number, so surely one document describes the pair?**

A matching version number doesn't mean a shared document in this case. Each of the two has a separate system card, which is the detailed documentation for a Claude model. Read about Claude Haiku 4.5 at https://www.anthropic.com/claude-haiku-4-5-system-card and about Claude Sonnet 4.5 at https://www.anthropic.com/claude-sonnet-4-5-system-card. Should you also evaluate Claude Sonnet 4.6, it has a third card to itself at https://www.anthropic.com/claude-sonnet-4-6-system-card. All three are linked from the Model cards page in the Claude Platform documentation.